**Reading the two chat-and-session switches on a tag key**

An IT administrator at a design agency hears that a "client" label has started applying to chats and sessions as well as projects. He wants to tell whether someone merely permitted it or made it mandatory. Such a label is a Claude project tag key, and the Compliance API endpoint `GET /v1/compliance/activities` records setting changes as `claude_project_tag_key_updated` activities.

Two fields answer his question. When `action` is "allow_on_chats_and_sessions_updated", `allow_on_chats_and_sessions` is true if people can now put the key on chats and sessions. When `action` is "require_on_chats_and_sessions_updated", `require_on_chats_and_sessions` is true if an admin now requires the key there. Under every other action, each field is null. His report should check `action` first, because a null does not mean the setting is off.